A small studio's bedtime story app is ready to go out with no server and no embedded key, and the lead needs the setup steps. The app calls Claude through Claude for Foundation Models, the beta Swift package for the OS 27 betas, so App Attest fits: Apple's service proves each installation is genuine. Setup requires an Apple Developer Team ID and the admin role in the Claude Console organization.

1. In Xcode, add the **App Attest** capability to the app target under **Signing & Capabilities**.
2. At `platform.claude.com/keys/app-integrations`, click **Create app integration**.
3. Enter a name and select the workspace to bill.
4. Supply the Team ID and one or more bundle IDs, up to 32, then click **Create app integration**.
5. Copy the client ID (`clid_...`) from the **Overview** tab and pass it in code:

```swift
ClaudeLanguageModel(name: .sonnet5, auth: .appAttest(clientID: "clid_..."))
```